With `egress.mode: gateway`, the egress gateway mode on Kubernetes, a self-hosted Claude Managed Agents upgrade from 0.15.0 or earlier needs your server's Services named in the sandbox values file (such as `cma-values.yaml`). `helm upgrade` fails if they're missing. The same upgrade has a different setup-dependent step on Docker Compose: if you have your own Compose files or mounted files, update the earlier Compose paths so the new stack can find them.